# Code review: a Python error classifier for Compliance API calls

This Python function decides what a cleanup job does after a failed Compliance API request.

```python
def next_step(status, headers, body, attempt):
    kind = body["error"]["type"]
    if kind == "invalid_request_error":
        return ("malformed_request", None)
    if status == 429:
        return ("retry_after_seconds", 5)
```

**Comment 1: conflicts are mislabeled.** Both 400 and 409 use `invalid_request_error`. A 409 is a valid, authorized request that clashes with the resource's present state, so branch on `status`.

**Comment 2: a 409 needs its cause removed.** On `DELETE /v1/compliance/apps/projects/{project_id}`, a classic project (`is_coordinated` is `false`) conflicts while chats are attached. The job lists them with `GET /v1/compliance/apps/chats?user_ids[]={user_id}&project_ids[]={project_id}`, removes each through `DELETE /v1/compliance/apps/chats/{claude_chat_id}`, and tries the project again. `project_ids[]` needs at least one `user_ids[]` beside it, taken from List organization users.

For a project in the new projects experience, the 409 about sessions "this API cannot delete" repeats on every retry until the cause is gone. That request deleted nothing, while sessions removed by an earlier request stay removed.

**Comment 3: the fixed wait ignores the server.** Use `retry-after`, which might include a small margin beyond `anthropic-ratelimit-requests-reset`. Without the header, start at 1 second and double up to 60.

```python
def next_step(status, headers, body, attempt):
    if status == 409:
        return ("resolve_conflict", None)
    if status == 400:
        return ("inspect_400", None)
    if status == 429:
        wait = headers.get("retry-after")
        if wait is None:
            return ("retry_after_seconds", min(60, 2 ** attempt))
        return ("retry_after_seconds", int(wait))
```

Here `attempt` counts from 0.

**Comment 4: log 429s carefully.** On a very large session, the messages endpoint for local sessions (those on users' machines) might return "Server busy reading large transcripts". That 429 is not a rate limit or an organization limit, so it should not be recorded as one.